Sentry paired its Seer debugging agent with a Claude agent that writes the patch and opens the PR (pull request). According to Anthropic, the work was done with Claude Managed Agents, Anthropic's suite of APIs for building and deploying production-grade agents, and a single engineer built it in weeks instead of months.